# Permission rules and the sandbox in Claude Code 2.1.259 and 2.1.260

A permission rule in Claude Code names a tool and puts a pattern in parentheses, as in `Read(./**/build/**)`. Version 2.1.260 became stricter about how rules are written. A rule with text after its closing parenthesis, such as `Bash(ls) x`, never matched anything and used to be silently ignored; it is now reported as an invalid setting. Backslashes can also mislead. In `Edit(C:\dir\(name)\**)`, the sequence `\(` is read as an escaped parenthesis rather than a path separator, and the settings error for such a rule now suggests an unambiguous spelling.

The reach of deny rules changed twice. Version 2.1.259 applied `Read()` deny rules to the arguments of Bash commands, and 2.1.260 reverted that. The change had denied `npm run build` under a `Read(./**/build/**)` rule in every mode, and it had made `cd … && grep` prompt even in auto mode.

For hosts that nobody is watching, 2.1.259 added `--permission-prompts none`. Under this flag, anything that would prompt is denied automatically. The active permission mode, auto mode included, keeps deciding.

Commands that a person types are treated differently from 2.1.260 onward. A command entered at the `!` bash-mode prompt runs outside the sandbox even when strict sandbox mode is on, which is this setting:

```
sandbox.allowUnsandboxedCommands: false
```

The changelog likens this to typing into one's own terminal.